A single good result on one machine leaves the others unconfirmed if your Claude Enterprise MCP tunnel is deployed on more than one host or cluster. Have the member ask Claude to use the connector's tool again, as many times as needed, and watch for a new line everywhere. Skip this only when the procedure you're following says which install to test. The log to watch in each place belongs to the proxy service, `mcp-proxy`.